With the Attio integration, a user can search and filter the pipeline held in their Attio CRM (customer relationship management system) from Claude. The Attio listing in the Claude marketplace names four criteria for this searching and filtering: stage, funding round, role, and location. The listing phrases it as "Search and filter your pipeline by stage, funding round, role, or location."